**Q: I assumed our Admin API key covers everything under `/v1/organizations`. I can use it to look up a service account too, right?**

No, not for this call. The Claude API's Get Service Account endpoint, `GET /v1/organizations/service_accounts/{service_account_id}` (one of the beta organization endpoints), does not accept Admin API keys. It requires an OAuth access token that carries the `org:admin` scope. If your script currently holds an Admin API key, swap that credential for such a token and send it in the `Authorization: Bearer` header. You can obtain the token by running `ant auth login --scope org:admin`, or through a workload identity federation rule.